On Monday mornings, a project manager named Diego spends an hour building the week's to-do list by hand. He scrolls back through Slack, opens meeting notes in Google Drive, and compares both with what is still open in Asana.

Claude Tag, which puts Claude in a channel of a team workspace like Slack, accepts complex tasks like this one straight from the channel. Once Claude has been added and given access to those sources, Diego can tag it and write:

"Compile a list of outstanding action items for this week. Check the threads from the last three days in this channel, our meeting notes in Google Drive, and our open Asana tasks."

A single message names the result he wants and the three places to look. Claude Tag is available for Team and Enterprise accounts.